Prompt injection is a risk of Claude's computer use tool. It arises when content that Claude encounters contains commands: in some circumstances Claude follows them even when they conflict with your instructions. Text on a webpage or inside an image might override what you asked for or cause mistakes. To limit the risk, isolate Claude from sensitive data and sensitive actions.